**Q: My test request can't reach the server after redeploying the old release on Kubernetes, and I haven't touched anything since Helm finished. Did I skip something? First rollback of self-hosted Claude Managed Agents for me.**

Check whether you restarted your port-forward, which comes first in the post-redeploy sequence:

1. Restart any port-forward and any workers that you stopped.
2. Start a session and ask the agent to run a command.
3. If the command runs, start your clients again.

Keep clients stopped until the command in step 2 has run. If the check fails with the port-forward and workers back up, or if an earlier rollback step failed, troubleshoot the deployment. The same order applies after a redeploy on Docker Compose.